Linking an AWS account, Google Cloud project, or Azure subscription from the wrong Anthropic organization is a mistake you can't fix on your own, since moving a linked account isn't self-service. The account goes to whichever organization is active when you link. To confirm or change it, look at the foot of the sidebar in the Verification Portal, where the current organization's name is shown and can be clicked.